"Prompting Claude Sonnet 5.6" is Anthropic's model-specific prompting guide for Claude Sonnet 5.6. It addresses nine topics: effort, reducing thinking, unrequested changes, research and long agent tasks, computer use, progress updates and reports, system prompt rules, formatting instructions, and safeguard refusals. Developers using this model should read it before the general prompting techniques for current Claude models.